Short identifiers are easier to paste, so an engineer at a drone surveying company put just the key's ID into his new Amazon S3 bucket's encryption setting. The Claude Console's check failed. He's now about to try the full ARN of the key's alias.

That attempt would fail as well. He is building customer-owned storage for Enterprise Frontier Safeguards (EFS, currently in beta), a bucket in his own cloud account for a workspace's Sealed Safety Data. Its default encryption has to name the KMS key by the key ARN. **Test setup**, which the **Connect storage** dialog runs, rejects each of the three other forms:

- a bare key ID
- an alias name
- an alias ARN

The fix is to look up the ARN of the key itself, enter it in the bucket's default encryption, and click **Test setup** again.